The developer of a home-brewing recipe calculator can sign in with his Claude account, but his brother, recruited for a weekend trial, can't. The developer has started reading through server logs.

A setting in the Claude Console is the place to look. For signing in with Claude, which is in beta, the OAuth app's **Settings** tab shows **Who can link**. If it reads **Test users only** and a tester can't sign in, add that tester's email address to the app's **Test users** list. Here that means the address of the brother's Claude account.

While the setting has that value, the login page should show the Claude sign-in button only to test users, for example by checking a cookie. Otherwise every visitor sees a button that fails for them.